The ip-clause-review skill in Anthropic's claude-for-legal ip-legal plugin tells Claude to end its output with a next-steps decision tree, following the `## Outputs` section of the practice profile CLAUDE.md. Five default branches exist: draft the X, escalate, get more facts, watch and wait, and something else. The skill calls them "a starting point, not a lock-in" and says to customize the options to what the review just produced. In its words, "The tree is the output; the lawyer picks."